`betaZodTool`, imported from `@anthropic-ai/sdk/helpers/beta/zod` in the Claude TypeScript SDK, defines a tool whose input is described by a Zod schema. The beta tool runner (`client.beta.messages.toolRunner`) validates each tool input against that schema before it calls `run`. With eager input streaming, where tool input streams as it is generated, a tolerant parser can let malformed input through, and the Zod check catches missing or mistyped fields.

```typescript
const getWeather = betaZodTool({
  name: "get_weather",
  description: "Get current weather for a location",
  inputSchema: z.object({ location: z.string() }),
  run: async ({ location }) => `72°F and sunny in ${location}`,
  eager_input_streaming: true, // accepted as an option on SDK 0.136.0 and later
});
```